**Decision guide: matching a problem to a specialized agent**

Anthropic's guide "Scaling agentic coding across your organization" (insights as of August 2025) gives five examples of specialized agents that teams can build on agentic coding platforms like the Claude Code SDK: intelligent on-call automation, migration and modernization specialists, continuous documentation engines, performance optimization agents, and regulatory compliance agents. The cases below match four common engineering situations to the guide's descriptions.

**Routine incidents keep recurring.** Intelligent on-call automation fits. These agents watch system health, parse complex log files, correlate errors across microservices and apply targeted fixes. The guide says they can handle memory leaks, database connection issues or service scaling, and that they escalate only when a person's judgment is required.

**A system has to move to a different technology.** Consider a migration and modernization specialist, purpose-built for that transition. In the guide's example, a legacy-to-cloud agent might learn existing mainframe COBOL patterns and systematically turn them into containerized microservices, preserving business logic while the architecture is updated.

**Documentation no longer matches the code.** A continuous documentation engine follows code changes, understands architectural decisions and revises technical documentation automatically. It can keep runbooks, system diagrams and API documentation aligned with what is actually implemented.

**An application has performance problems.** Performance optimization agents analyze how the application performs, identify bottlenecks and implement optimizations. According to the guide, they can monitor database query performance, propose indexing strategies, or use production metrics to optimize algorithm implementations.